**A running feed of a thread's events**

For a tutoring app, Declan is writing a panel that should display an agent's activity as a running feed. The app uses Anthropic's beta Managed Agents API for Amazon Bedrock, and the panel follows one strand of a session at a time.

Such a strand is called a session thread, and Stream Session Thread Events is the endpoint that streams its events:

```http
GET /anthropic/v1/sessions/{session_id}/threads/{thread_id}/stream
```

Declan inserts the session's ID and the thread's ID and sends a `GET`. The final segment is `/stream`, attached directly after the thread ID; the path ending in `/events` belongs to List Session Thread Events, which lists the events instead. His panel also needs to recognize two event types for tool output, because the result of a built-in tool call can be a `user.tool_result` event or an `agent.tool_result` event.